Career planning stretches over many conversations, and it is useful when Claude recalls which roles you are targeting, what you prioritize and how you prefer to work. Inside a Claude Project, that continuity comes from the Memory feature, which learns from the chats held in the Project so later discussions can pick up from earlier ones.